Emeka found the culprit quickly. A coworking chain's room-booking test agent could still reserve a room after its booking role was removed, and he corrected the setting in Keycloak. His realm accepts the workload authorization grants signed by the chain's self-hosted Claude Managed Agents deployment, and the earlier tests in his run had already passed. He would like to rerun the single failure and move on.

A failed test of such a realm calls for more: fix that check, and then repeat every test. For Emeka, that means the tests for accepting grants and the operator's tests, including the scope test in which `roles` must get `invalid_scope`. It also means all four configuration changes: removing each role, changing the MCP server's URL in every scope's mapper, changing the **Custom audience mapping** value, and replacing the executor's claim name.